A freelancer is hired for a month to build a caption writer for a photo-printing company. The lead developer wants the credential used for that work to do little damage if it escapes: it should die on its own, and it shouldn't work from just anywhere.

Claude Platform has a control for each concern. Key expiration limits how long a leaked Developer API key stays usable. It is chosen when the key is created on the Claude Console's API keys page and can't be changed afterward. The presets are 3 hours, 1 day, 7 days and 30 days, and a custom date and time is also possible; an organization's maximum expiration policy caps both. Once the key expires, requests return a 401 `authentication_error`.

IP allowlisting limits where a leaked key works. It has to be turned on, and it is in beta.